**Q: So SEP-1613 is the proposal that gave MCP complete support for every JSON Schema 2020-12 feature, right?**

Not quite: its scope is narrower. SEP-1613, a Model Context Protocol (MCP) proposal created 2025-10-06, establishes the foundation. It makes JSON Schema 2020-12 the default dialect for schemas embedded in MCP messages (tool `inputSchema` and `outputSchema`, and elicitation `requestedSchema`) whenever no `$schema` field declares a different one.

Comprehensive support for 2020-12 features is the subject of a separate proposal, SEP-834, titled "Full JSON Schema 2020-12 Support," which SEP-1613 lists as related work. In short, SEP-1613 settles which version is assumed, and SEP-834 addresses full feature support. SEP-1613 is Final and doesn't reflect later protocol changes, which are found in the current MCP specification and changelog.